**Q: New to Claude Managed Agents. Is there a guided setup, and a way to review my agent's security settings that won't change anything?**

The `claude-api` Agent Skill offers a subcommand for each. Claude Managed Agents (beta) is Anthropic's hosted surface for server-managed stateful agents. To set up a new agent through an interview-driven walkthrough, type:

```text
/claude-api managed-agents-onboard
```

For the security review, type:

```text
/claude-api managed-agents-secure
```

The second command checks an agent's settings against the "Secure your Managed Agents deployment" guide. The check is read-only, so it leaves the settings as they are. `managed-agents-secure` is available in the version of the skill bundled with Claude Code.